The `inspection-to-capa` skill in the Claude for Manufacturing plugin produces seven outputs: the nonconformance report (NCR) in the plant's controlled template, the containment plan ordered by urgency, the recurrence finding with whether the previous fix held, the ranked candidate causes with their discriminating tests, the drafted 8D report, the evidence appendix, and the redacted customer pack.